Before installing a Helm chart for an esports league's match-results assistant, a developer asks what happens if she leaves the credential settings untouched. She would rather not carry a lasting secret from a browser into the cluster.

The chart for MCP tunnels on Claude Platform (research preview, access by request), which connect Claude to private MCP (Model Context Protocol) servers, defaults to what she wants. `setup.enabled: true` is the default, and the chart calls it Managed mode. Elsewhere it is named programmatic access or the programmatic flow, under the tab **With programmatic access**. A setup component obtains the tunnel token and creates the certificate, so no long-lived secret is copied by hand.

There is one prerequisite. The setup component authenticates through Workload Identity Federation, which requires a federation rule with the `workspace:manage_tunnels` scope. She creates that rule first, then installs.